Amara is building a coaching app where each client signs in with their own Zoom account. Her code passes the person's userId in the request and gets back "Invalid token". Her teammate's nightly backend script passes user IDs without trouble, which confuses them both.

The difference is the app type. According to the Zoom plugin's `build-zoom-rest-api-app` skill (anthropics/knowledge-work-plugins), the `me` keyword, which is written in place of a userId, follows opposite rules in the Zoom REST API:

- User OAuth apps must use `me`.
- Server-to-Server (S2S) OAuth apps must not use `me`.

The skill maps an "Invalid token" error when using a userId to a User OAuth app that should be using `me`. Amara's app is User OAuth, so she replaces the userId with `me`. Her teammate's S2S script must not make the same change. The rules are detailed in `concepts/api-architecture.md`.